Callum arrived on Monday morning expecting a refreshed forecast for his landscaping company, but the planning folder on his laptop looked exactly as he had left it on Friday. The automatic 9am run had been set up in Claude, yet the laptop had stayed asleep in his bag until ten.

The cause lies in a condition of Claude's scheduled tasks, the tasks Claude runs at times you set. For a scheduled task to use a folder on your computer, Claude has to be able to access that folder while the task runs. That requires the computer to be on and awake, with the Claude desktop app open. Because Callum's forecast model lives in a folder on the laptop, he now leaves the machine powered on and awake and keeps the Claude desktop app open when the Monday task is due.